**About to report a Claude Desktop problem. Is "the Code tab is broken" plus a description enough, or what else should go in?**

A description alone leaves out the essentials. A report about the Claude Desktop app should contain four things:

- your desktop app version
- your operating system
- the exact error message
- relevant logs

Copy the error word for word, for example `Failed to load session`, instead of paraphrasing it. For the logs, open **Help > Troubleshooting** and select the item starting with **Show Logs** to save them as a zip file. Read through any excerpts before putting them in a public issue, because they can reveal file paths and other environment details.